**How much of a long page does Claude Code read? It keeps dropping the last part.**

The amount depends on who does the fetching. The built-in `web-fetch` subagent, which reads web pages on Claude's behalf, covers a page in full up to roughly 48,000 characters. When Claude calls the WebFetch tool itself, without the subagent, the first 100,000 characters are read.

If the end of a long page is missing from Claude's reply, or Claude tells you that some of it went unread, ask it to fetch the next part of the page. That request needs Claude Code v2.1.290 or later, so update first if your version is older.